When Node.js is already installed in a dev container, for instance because the container is based on a Node.js image or uses nvm, the separate Node.js feature can be left out of devcontainer.json. A single entry is then enough to install the Claude Code CLI:

```json
"features": {
    "ghcr.io/anthropics/devcontainer-features/claude-code:1": {}
}
```

That identifier refers to the claude-code feature in the GitHub repository anthropics/devcontainer-features.